Someone holding a Lite usage-based seat in a Claude Enterprise organization falls outside the supported group, while colleagues on Premium seats, Standard seats, or any other usage-based seat are covered. Team organizations have no such distinction, because all Team seats qualify. These seat rules determine who can use the new version of Claude projects during its public beta on Team and Enterprise plans.